**Questions and answers: TRES settings fields**

*How can the available fields be listed?*
The tres-settings-management skill in the TRES Finance plugin for Claude Code names four calls to the TRES MCP `introspect` tool. `introspect("OrganizationSettingsObjectType")` and `introspect("PlatformSettingsObjectType")` return all readable org and platform settings. `introspect("setOrganizationSettings")` and `introspect("setPlatformSettings")` return all writable ones, with descriptions.

*What do the Pricing and ERP Integration categories control?*
Pricing determines where asset prices come from, along with stablecoin pegging and swap alignment. ERP Integration determines how data syncs to accounting systems (NetSuite, Xero, QuickBooks).

*And Cost Basis, Commit Pipeline and Internal Transfers?*
Cost Basis covers how gains and losses are calculated (FIFO, LIFO, etc.), whether per wallet or org-wide, and impairment. Commit Pipeline handles the schedule for automatic data processing, priority, stuck detection and sync hours. Internal Transfers concerns the detection and matching of transfers among an org's own wallets.

*Which organization fields need sub-fields in a query?*
Five return objects or lists instead of scalars. `peggedStableCoinsToFiat`, the stablecoins treated as equivalent to fiat, takes `assetName` and `currency`. `pricingApiSourcePerAsset`, a custom pricing source per asset, takes `assetName` and `pricingApiSource`. The NetSuite currency mapping `netsuiteCurrencySymbolToInternalId` takes `currency` and `internalId`. `simpleMatchingStrategies` holds reconciliation time windows in `beforeRange` and `afterRange`, and `proofOfFunds`, the proof of funds client config, takes `organizationName`.

```graphql
query {
  admin {
    orgName
    organizationSettings {
      netsuiteCurrencySymbolToInternalId {
        currency
        internalId
      }
    }
  }
}
```